`AccountRootAdmin`, `AllowClaudePlatformOnAWSCrypto`, and `AllowClaudePlatformOnAWSDescribe` are the `Sid` values of the three statements in the sample KMS key policy for customer-managed encryption keys (CMEK) on Claude Platform on AWS. The first allows `kms:*` to `arn:aws:iam::<AWS_ACCOUNT_ID>:root`. The second allows `kms:Encrypt`, `kms:Decrypt`, and `kms:GenerateDataKey` to the service principal `aws-external-anthropic.amazonaws.com`. The third allows `kms:DescribeKey` to that same principal. Substitute the ID of the AWS account hosting your organization for `<AWS_ACCOUNT_ID>`.